# Questions and Answers: Numbers in the seo-ai-visibility Audit Checklist

The seo-ai-visibility skill in Anthropic's Small Business plugin includes an audit checklist that sets some numeric limits and declines to set others.

**How long can a title tag be?**
Under about 60 characters. Length alone does not earn a pass, because the title must also be present, be unique and say what the page is.

**What is the limit for a meta description?**
Under about 155 characters. It too has to be present and unique, and it should read like a person wrote it.

**How many words should a page have?**
The checklist gives no target number. A page should be long enough to answer the question, and in the checklist's words, "thin is a symptom, not the disease."

**How are fixes to these items rated?**
Repairing titles and meta descriptions is medium impact and small effort, the same rating as publishing llms.txt. Rewriting thin or unanswering content is high impact and large effort. Three fixes combine high impact with small effort: unblocking crawlers, correcting wrong or contradictory facts, and adding schema.org structured data. Claiming and completing business listings is high impact and medium effort, while fixing JavaScript-only content is high impact with varying effort.

**How many findings appear in the report body?**
Five. Claude places everything else in an appendix. The sample report, written for a made-up business, has a one-line summary, five ordered fixes with impact and time estimates, and a note on what could not be checked.

**Does the site receive an overall score?**
No. The checklist gives two reasons: a single number hides which fix matters, and it invites comparison with a competitor's number that does not exist.